**Q: My team wants to fine-tune a model so it handles our internal documents better. I'd rather work on prompts for Claude. What arguments do I have?**

The evaluation in the Claude Cookbook's Retrieval Augmented Generation (RAG) guide, published July 2, 2024 and drawn from the Claude documentation of that time, gives two advantages of prompt engineering over fine-tuning.

First, prompt engineering preserves the model's general knowledge, whereas fine-tuning risks catastrophic forgetting, in which that general knowledge is lost. Second, prompt engineering is more effective at helping the model understand and use external content such as retrieved documents.

The second point applies directly to your case. A RAG system lets Claude draw on internal knowledge bases or support documents to answer domain-specific questions, and those retrieved documents are the external content in question.